**Pushwoosh ManyMoney: An Introduction**

Pushwoosh ManyMoney is a plugin listed in the Claude marketplace. It links an AI client to the user's Pushwoosh project, and through that link the user can plan, build, launch and analyze cross-channel messaging by writing prompts in natural language. Cross-channel here means messaging that spans more than one medium, and the listing names four kinds of preset that can be drafted: push, email, SMS and in-app.

The building side of the plugin covers three groups of objects. A user can create audience segments and events. A user can draft presets for any of the four channels. A user can also build Customer Journeys and adjust them afterward. All of this happens from inside the AI client.

The analytical side answers questions about what has happened. According to its listing, Pushwoosh ManyMoney can diagnose why a message failed, and it can generate revenue and campaign analytics. The listing states that both tasks are done without the user leaving the chat or writing SQL.

Two limits described in the listing define the plugin's reach. The first concerns authority: every action runs under the user's own Pushwoosh permissions. The second concerns delivery: sending live messages is intentionally not exposed, and the stated reason is to prevent accidental broadcasts. A user can therefore draft an SMS preset or rework a Customer Journey by prompt, but the plugin does not offer a way to send a live message from the chat.